Two practical needs shape the threat model in the April 2026 Claude Cookbook vulnerability detection agent, which is built with the Claude Agent SDK. One is splitting a real repository among several bug-hunting find-agents running in parallel, and the rows to divide up come from the entry-points table. The other is carrying what the code-only bootstrap draft couldn't settle, such as deployment context, attacker-controlled inputs and blast radius, into the interview with the application owner. That handoff is the open-questions list. On the 45-line practice target both turns are thin, and the shape of these two outputs is the point.